**Walkthrough: how CodeRabbit's coding agents run on Vercel**

CodeRabbit builds on Claude to validate AI-generated code, giving engineering teams control over what ships. Its agents write code and test it, which means they need a safe place to run it. CodeRabbit uses two Vercel products for this, as Anthropic described on September 23, 2026.

1. **Isolation.** Vercel Sandbox runs each agent's code in its own isolated Linux microVM. The microVM has its own filesystem and network, and it is kept away from other jobs and from CodeRabbit's own systems.
2. **Coordination.** Vercel Workflows coordinates the work. A long-running job can pause, resume and finish without hitting a time limit.
3. **The plan change.** CodeRabbit had been on a pay-as-you-go Vercel plan. Its engineering and product leaders wanted a committed plan instead.
4. **The funding.** The company paid for the upgrade from its recently expanded Anthropic commitment through Claude Marketplace, where customers can direct part of such a commitment to partner tools. Because the budget was already approved, the deal closed within a week.

Blair Pierson, CodeRabbit's Head of Global Partnerships, summed up the arrangement: "The value for us is flexibility: backing the tools our engineers trust with a budget we’ve already approved." He added that CodeRabbit can deliver that same value to its own customers directly on Claude Marketplace.